**`CLAUDE_CODE_MAX_CONTEXT_TOKENS` with an unrecognized ID and no `[1m]`**

`CLAUDE_CODE_MAX_CONTEXT_TOKENS`, the environment variable that sets the context window Claude Code assumes for a model, needs no companion setting when two conditions hold: Claude Code doesn't recognize the model ID, and the ID doesn't contain `[1m]`. Proactive compaction keeps running, at the window that you declared. A version requirement applies to an ID such as `claude-sonnet-latest`, where this behavior needs Claude Code v2.1.324 or later.